**Each of our three teams uses its own scripts to upload to Claude. Does every team get a separate storage allowance, and how big can one file be?**

The storage cap in Claude's Files API applies to the organization. All files together may total at most 1 TB per organization, so if your three teams work under one organization, their uploads share that 1 TB.

A second limit applies to each file: the maximum size is 500 MB, however much of the total remains unused.

Files persist until they're deleted or reach their optional expiry. To see what is stored, iterate the list from the Python SDK (0.124.0 or later, no beta header), which is a free operation:

```python
for f in client.files.list():
    print(f"{f.id}: {f.filename} ({f.size_bytes} bytes)")
```